**Hosted browsers with the browser toolset (Anthropic Python SDK)**

A hosted browser, run by a provider, can sit behind a driver for `browser_toolset_20260801` (used through `client.beta.messages`). In that setup, egress rules and isolation are the provider's, so a request that your driver's interception misses can reach whatever the provider's network can. A hosted browser also cannot mount your upload roots. For the `file_upload` tool, either refuse path uploads and use `document_ids`, or check the paths where the browser runs.